**Q: Any numbers on how much outcomes helps in Claude Managed Agents?**

A: Anthropic reported figures from its own testing on May 19, 2026. Outcomes, the feature in which an agent works toward a developer-written rubric and a separate grader checks the output, improved task success by up to 10 points over a standard prompting loop. The largest gains came on the hardest problems. File generation quality also improved: Anthropic's internal benchmarks showed +8.4% task success on docx and +10.1% on pptx. The 10-point figure is an upper bound, stated as "up to 10 points," and the docx and pptx results come from Anthropic's internal benchmarks.